**Q: I saw a lesson called "Putting It All Together" on Claude Academy. Which course is it from, and what's in it?**

It belongs to Claude Academy's AI Fluency for Creative Work course. The lesson has two main parts. One is a 12-minute video that assembles the course's full analytical flow using one illustrator's work. The other is an exercise named "Your Personal AI Use Policy", in which you gather everything you have built into a single living policy on how you use AI. Reflection questions follow the exercise, and the next step after the lesson is a short assessment for the certificate.